**The diagnosis header and kind `multiple`**

The diagnosis header in a Claude API response explains why a replayed `thinking` block failed the preserved-thinking check on models such as Claude Fable 5.2. When several history edits affect the same request, the API reports only the earliest of them: the header names the cause of the first failing block, and the kind says `multiple`. The remaining edits are listed by `prefix_diff.py`, a script that compares a request pair. Whether a cloud platform forwards the header on a 200 response is up to that platform.